**Poll or push: choosing a delivery mode for MCP Events**

The MCP Events extension, as accepted in SEP-3415 (Final, created 2026-10-05), defines poll, push and webhook delivery. Servers advertise modes per event type and none is mandatory, so the first check is what the event type offers. This guide compares poll and push; the current specification governs any later changes.

**What they share.** Both work one subscription at a time. Each `events/poll` request carries a single subscription, so five subscriptions mean five poll loops. With push, five subscriptions mean five `events/stream` requests.

**Poll fits a client that runs on its own schedule.** The server's `nextPollMs` interval is a recommendation, and a client MAY poll less often. Slow polling has one risk: the cursor, the client's saved position, can fall outside the upstream's retention window, and the server then reports `truncated: true`.

**Poll asks little of the server.** Each request supplies the event name, arguments and cursor, so no per-client state is required by the protocol. A server SDK MAY keep a poll-lease table for lifecycle hooks or a ring buffer of recent events for emit-only event types. That state is ephemeral and rebuildable, is not required to answer a poll, and is owed to no specific client.

**Push fits a client that can keep a request open and wants events as they occur.** `events/stream` is a long-lived JSON-RPC request. Its `id` allows cancellation through `notifications/cancelled` and is echoed in `_meta` on each `notifications/events/*` message, so concurrent streams on stdio can be demultiplexed. The conventions match the core `subscriptions/listen` stream: `notifications/events/active` confirms first with `cursor`, `truncated` and `heartbeatMs`, events follow as `notifications/events/event`, and an empty `StreamEventsResult` closes the stream gracefully.